`advisor_20260301` is the Messages API server tool version of the advisor, a model consulted mid-turn for strategic guidance. Claude Managed Agents (beta) offers the advisor too, as the `advisor` member of an agent's `multiagent` block, with differences in configuration and delivery. The Managed Agents member has no `max_uses`, `max_tokens`, or `caching` fields, and its advice comes through thread events rather than in `advisor_tool_result` blocks.